**Scoring the consultant's suggestions in a garden planner**

A garden design app runs on Claude Sonnet 5.6 and has it consult Claude Opus 5.6 on difficult planting layouts. The developer plans a script that pulls out each suggestion, stores the text and searches it for plant names.

That script can't be built. The consultation uses the advisor tool, a beta feature, and the advice for Claude Sonnet 5.6 is returned encrypted, inside an `advisor_redacted_result` block. Application code has no way to read what the block contains, so there is no text to store, search or display.

The developer should drop any code that expects readable advice and run the plant-name check on Claude Sonnet 5.6's own replies. Claude Opus 5.6 can stay, because it is among the accepted advisors; one that isn't accepted returns a 400 error.